**Support thread: a budget smaller than intended and a trace link for the wrong workspace**

*Developer:* I start Claude Managed Agents sessions from C# (beta). I wanted a $25 budget and wrote `Amount = "25"`. My API key belongs to our team workspace, and I log the trace URL with `default` in the path. Is either of these wrong?

*Reply:* Both need a change.

The budget's `MaxListCost` holds two fields, `Amount` and `Currency`. `Amount` is a string that counts cents, so `"25"` with `"USD"` means twenty-five cents. Twenty-five dollars is `"2500"`, and five dollars is `"500"`. Put the budget in the creation call, because a session that already exists can't be given one afterward. This version also turns on async tools:

```csharp
using Anthropic.Models.Beta.Sessions;

var session = await client.Beta.Sessions.Create(new()
{
    Agent = agent.ID,
    EnvironmentID = environment.ID,
    AsyncTools = new BetaManagedAgentsSessionAsyncToolsEnabledParams(),
    Budget = new() { MaxListCost = new() { Amount = "2500", Currency = "USD" } },
});
```

Here `agent` and `environment` are the objects you created earlier, and the session points to them by ID.

For the trace link, the segment after `workspaces/` identifies the workspace. The word `default` is correct only for a key in the Default workspace:

```csharp
Console.WriteLine($"Trace: https://platform.claude.com/workspaces/default/agents/sessions/{session.ID}");
```

Since your key lives elsewhere, substitute your workspace ID for `default`.

*Developer:* Do I also need to attach a beta header to the session call?

*Reply:* No. The Managed Agents methods sit under `client.Beta`, and each of them sends its beta header on its own.